**Getting lint errors reported and fixed your way in Claude Code**

Handling lint problems has two halves: running the linter so that Claude sees its errors, and telling Claude how you want them resolved. Claude Code covers the first half with a hook on the `PostToolUse` lifecycle event, which executes the linter and passes the errors along to Claude. For the second half, you write your fixing rules as instructions Claude can read and apply. That piece is a skill, and `/fix-lint` is an example name for it.